**`allowWrite` and `denyRead` in a Claude Code `settings.json`**

`allowWrite` and `denyRead` are path arrays under `sandbox.filesystem` in Claude Code: the first grants sandboxed commands write access, and the second blocks their reads. In this `settings.json`, sandboxed commands can write to the build directory `/tmp/build` and to the kubeconfig in `~/.kube`, while the PostgreSQL password file `~/.pgpass` is hidden from them.

```json
{
  "sandbox": {
    "filesystem": {
      "allowWrite": ["/tmp/build", "~/.kube"],
      "denyRead": ["~/.pgpass"]
    }
  }
}
```